Seventeen tools appear in one Claude marketplace listing for standups and polls, and their names sort by leading verb. Three begin with create (`create_out_of_office`, `create_poll`, `create_standup`), two with delete (`delete_out_of_office`, `delete_report`) and two with edit (`edit_out_of_office`, `edit_report`). Four begin with get (`get_current_user`, `get_poll_participation`, `get_poll_results`, `get_standup_participation`), five with list (`list_out_of_office`, `list_polls`, `list_reports`, `list_standups`, `list_team_members`) and one with post (`post_report`). The listing is Geekbot's.